Only three add-ons changed in a sports-analytics firm's shared Claude setup for Slack, yet the change record is marked as possibly missing entries. The developer had assumed that mark was just for very long lists.

Length is one cause among several. On the Claude Tag event `ccr_agent_proxy_profile_updated` in the Activity Feed, `plugin_ids_incomplete` is `true` when `plugin_ids_added` and `plugin_ids_removed` might leave some of a Bundle's changed plugins out. The cases include these:

* A list was cut at 100 plugins.
* An entry removed from the Bundle wasn't a valid plugin ID.
* The organization uses a customer-managed encryption key or couldn't be checked for one, and both lists can then be empty.

Empty lists with the flag set therefore don't prove that nothing changed. Read the Bundle's plugin list with the Claude Tag API (beta, Claude Enterprise organizations only) to see what it holds now.